Late on a Friday, a carrier sales rep named Priya finishes reviewing a trucking company in Claude. Its safety scores and insurance look right for her lanes, and she wants to keep it on her working list so she can follow up on Monday. She would rather not open another app just to record it.

With the FlitIQ — FMCSA Carrier Intelligence plugin, she can stay in the conversation. FlitIQ Pro and Team subscribers can save carriers to their FlitIQ pipeline directly from a Claude conversation, and the plugin's tool list includes `flitiq_save_carrier`. It sits alongside lookup tools such as `flitiq_get_safety` and `flitiq_get_insurance`, so checking a carrier and saving it can happen in the same chat. The subscription is the condition: saving is described for Pro and Team subscribers, and the plugin itself requires one of those two plans.